Did a given Claude Messages API call get Priority Tier, the legacy tier for existing capacity commitments, or fall back to standard? The response answers the question next to its token counts:

```json
{
  "usage": {
    "input_tokens": 410,
    "cache_creation_input_tokens": 0,
    "cache_read_input_tokens": 0,
    "output_tokens": 585,
    "service_tier": "priority"
  }
}
```

Here the request was assigned Priority Tier. The field to read is `usage.service_tier`; in Python, after `message = client.messages.create(...)` with `model="claude-opus-4-8"` and `service_tier="auto"`, the statement `print(message.usage.service_tier)` displays it.